**Error handling around `query()` in the Claude Agent SDK for Python**

`query()`, the async function for querying Claude Code in the Claude Agent SDK for Python, is guarded by putting its `async for` loop in a `try` block. The handlers run in this order: `CLINotFoundError`, `ResultError`, `ProcessError`, `CLIJSONDecodeError`. `ResultError` sits above `ProcessError` because it is a subclass of it.

```python
from claude_agent_sdk import (
    query, CLINotFoundError, ResultError, ProcessError, CLIJSONDecodeError,
)

try:
    async for message in query(prompt="Hello"):
        pass
except CLINotFoundError:
    print("Please install Claude Code")
except ResultError as e:
    print(e.result or e.errors)
except ProcessError as e:
    print(f"Process failed with exit code: {e.exit_code}")
except CLIJSONDecodeError as e:
    print(f"Failed to parse response: {e}")
```